A developer at a furniture retailer runs a support chatbot on Claude through Google Cloud's Vertex AI. Every question a shopper asks goes out together with the same long returns policy, and she wants replies that arrive sooner and cost less.

Prompt caching fits this case. It is a Claude feature that saves the computational work done on a request and reuses it when that content is sent again, instead of throwing the work away. Responses come back faster, and text generation costs less. With caching enabled, her first request writes the work on the policy to a cache, and follow-up requests read it back. She has to keep the policy text identical between requests, because the cache needs exact matches. The cache is also short-lived: the Claude Academy course "Claude with Google Cloud's Vertex AI" gives its lifespan as 5 minutes.